**Telling Claude what a memory store holds**

To let Claude know the purpose of a memory store in Claude Managed Agents, write that purpose into the store itself when you create it. Text like "Personal shopping preferences for a single customer: sizes, style, budget, favorite brands, and materials to avoid." reaches the model because it gets rendered into the agent's system prompt each time the store is attached. The field that carries it is `description`, an argument of `client.beta.memory_stores.create` in the Python SDK. Write it for Claude as the reader. Memory stores are a public beta feature.